Aisha kicked off a CI pipeline through a Model Context Protocol server and got back an ID where she expected build output. Her first attempt checks on it in a tight loop with no pause. The ID belongs to MCP Tasks, an extension in which a server returns a task handle for long-running work, and the extension spells out how a client should poll.

Her client calls `tasks/get` with the `taskId` it received, and it respects the `pollIntervalMs` value, the polling interval the server suggested when it created the task. It continues until the status is terminal, which means `completed`, `failed`, or `cancelled`. Replacing the tight loop with one paced by `pollIntervalMs`, and exiting on those three statuses, gives Aisha correct behavior. Both client and server must have opted into the extension.